# Design Note: File Share Cleanup with a Managed Agent

**Goal.** A shared drive has an incoming folder holding thousands of unsorted files. An agent should read a spec describing the target directory structure, walk the folder, move each file to its project folder, archive duplicates and zero-byte files, and flag any item it cannot place with confidence. A web dashboard streams the agent's activity live.

**Why a managed agent.** On Claude Platform, a managed agent is an agent loop run by Anthropic instead of by our server. The alternative is a hand-written loop with its own `while` statement, stop reason handling and tool execution, which is the choice when full control is wanted. This job can last minutes, touches many files and should survive a network hiccup, and those traits favor delegating the loop.

**Mapping to the four primitives, in order.**

1. *Agent.* This is the persona, meaning the model, the system prompt and the toolset. One cleanup agent is defined and reused for every run.
2. *Environment.* It sets where the agent runs, either cloud or self-hosted, and how networking is configured.
3. *Session.* Each cleanup pass is one session, a single run of the agent in the environment and the unit of work.
4. *Events.* The kickoff message flows in, and actions, tool calls, results and replies flow out to the dashboard's activity feed.

**Networking.** The environment uses `limited` networking, which confines the sandbox and the web tools to hosts listed in `allowed_hosts`. Any host the cleanup needs goes on that list, and a task needing no network lists none. We rejected `unrestricted`, which is meant only for agents that must reach sites that cannot be named in advance.